A city's chief of staff is drafting next year's technology budget and needs a line for giving an AI assistant to 30 employees. She asks what the fixed portion would be and whether anything is charged on top.

Under Claude Enterprise, which Anthropic calls appropriate for government uses that don't require FedRAMP authorization, the cost has two parts. Seats are $20 per seat per month, billed annually. Usage is billed separately at standard API rates. For 30 seats, the seat portion works out to $600 per month, or $7,200 for the year, before any usage charges. The plan has a 20 seat minimum, which her group of 30 clears. Anthropic's article "How am I billed for my Enterprise plan?" is the reference for billing details.